Priya runs a three-person translation bureau and has started using AI for first drafts. Her results swing from excellent to unusable, and she has no method behind what she does beyond trial and error. She wants structured teaching on how to work with AI well.

Claude Academy has an open online course for this, called "AI Fluency: Framework and foundations." It teaches people to collaborate with AI effectively, efficiently, ethically, and safely. The method it teaches is the 4D framework, named for its four competencies: Delegation, Description, Discernment, and Diligence. By the end, a learner should be able to explain what AI Fluency means, say why it matters, and apply all four competencies to their own AI interactions. Priya can find the course at https://academy.claude.com/courses/ai-fluency-framework-foundations.